**Why a long-named MCP tool never reaches Claude**

An MCP tool can be missing from what Claude receives in Claude Code simply because its name is too long. The API accepts tool names of at most 128 characters, and the length that matters covers the `mcp__` prefix, the server name, the `__` separator and the tool name together. A long server name therefore uses up part of the allowance. When the total goes over, Claude Code does not send the tool and prints:

```
Tool "mcp__<server>__<tool>" is not sent to Claude: its name has <N> characters and the API accepts at most 128
```